Anyone who wants to see which connectors are already set up in Claude, or to add a Custom Connector for an internet-hosted remote MCP (Model Context Protocol) server, starts in the settings. Open Claude Desktop or Claude in a browser, go to the Settings page, and look at the sidebar. The entry to click there is "Connectors".